Device notches and the composer overlay are two things that a widget rendered in Claude has to allow for. The Claude host supplies four pixel values for the purpose, one each for top, right, bottom and left. A widget in an MCP app (an MCP server that serves interactive UI) finds them in `hostContext.safeAreaInsets: {top, right, bottom, left}`, and the `build-mcp-app` skill in Anthropic's `mcp-server-dev` plugin says they should be honored.